**Avoiding hand-written JSON schemas for MCP tools**

Claude needs a schema for every tool so that it understands when the tool applies and how to call it. Writing those JSON schemas manually is complex work. A developer who is building a Model Context Protocol (MCP) server in Python can skip that step by declaring tools as decorated Python functions and letting a library produce the full schema behind the scenes. That library is the official MCP Python SDK, whose version 1 provides the `@mcp.tool` decorator for this purpose.